A content manager spends half her week copying drafts into shared documents and pinging colleagues to read them. She wants the handoff to happen by itself while a person still signs off. Zapier's product marketing team built exactly that, as described in Anthropic's Claude Enterprise case study. The team uses Claude extensively for customer-facing material, including blog posts, social media and keynote presentations. Its automated workflows have three steps: Claude drafts the content, saves it to Google Docs, and then notifies team members in Slack that it is ready for review. People remain the reviewers; Claude handles the drafting, filing and notification.